# Review: a plan for moving Claude Code settings into the Enterprise Admin Console

The plan under review maps an organization's Claude Code managed settings to places in the console:

```
1. availableModels, base URL        -> JSON on the Claude Code page
2. sandbox on, allowed hosts        -> JSON on the Claude Code page
3. permissions.deny (one team only) -> JSON on the Claude Code page
4. hooks, statusLine, deniedModels  -> JSON on the Claude Code page
5. sandbox.filesystem.denyRead      -> copy "//opt/builds" as is
6. deny and ask rules               -> change every "//" to "/"
```

**Line 1: change.** `availableModels` becomes the **Model list** on the **Connection** page, and the default `model` goes first. The base URL belongs on that page too, with the provider, region, project or resource, and custom request headers.

**Line 2: change.** Sandbox settings in the JSON can't turn the sandbox on. List the hosts in **Allowed egress hosts** on the **Capabilities** page, and don't include a `*` entry.

**Line 3: change.** The JSON on the **Claude Code** page is the right place for `permissions.deny` and `permissions.ask` in general, but it applies to every developer. Rules for a single team go in a group's policy.

**Line 4: approved.** Hooks, `statusLine`, and restrictions such as `deniedModels` and `deniedMcpServers` are copied into that JSON. Hooks and the status line run commands on the developer's computer without asking first, and saved values apply once a developer has Claude Code 2.1.336 or later.

**Line 5: change.** The setting goes in the JSON, but Claude Code ignores an entry under `sandbox` that starts with `//`. Write `/opt/builds`. Entries in `disabledMcpjsonServers` need the same fix.

**Line 6: remove.** Deny and ask rules keep their `//`.